**Q: Can Claude for Financial Services line a company up against its competitors, or is it limited to one data vendor at a time?**

It can draw on more than one. Benchmarking is a common use case for Claude for Financial Services: it compares performance and valuation metrics across competitors using data from multiple providers. Those providers are reached through Model Context Protocol (MCP) connectors, which include Daloopa for fundamentals and KPIs from SEC filings and S&P Global for Capital IQ Financials and earnings call transcripts. You need valid licenses for the providers you connect. The product is built for research and analysis, not investment advice.